A developer who wants to study the Model Context Protocol (MCP) at an advanced level can follow a three-part course that moves from protocol features to transports and then to a test of what was learned. Those three parts carry the titles "Core MCP features", "Transports and communication", and "Assessment and next steps", in that order. The course is listed among the courses on Claude Academy under the name "Model Context Protocol: Advanced Topics".